# Worked example: trying hunspell for one Claude Code session

Priya already uses Claude Code's spell checking, which underlines misspelled words in the prompt input. Both aspell and hunspell are installed on her machine. Her user settings name no checker, so Claude Code runs aspell, the first it finds in the order aspell, hunspell, ispell. She wants to try hunspell once without editing `~/.claude/settings.json`.

She first confirms that hunspell is on her `PATH`:

```bash
hunspell --version
```

A `spellcheck` setting in a file passed to `--settings` applies to that session only. Her first `spellcheck.json` reads:

```json
{
  "spellcheck": { "enabled": true, "checker": "hunspell" }
}
```

She starts the session:

```bash
claude --settings spellcheck.json
```

Hunspell runs, but the `"language": "en_GB"` value in her user settings has no effect. Claude Code uses the `spellcheck` setting from a single place, preferring managed settings, then `--settings`, then user settings, and it doesn't merge fields across them. Her organization sets no managed `spellcheck`, so the file wins in full.

The fix is to state every field she wants in the file:

```json
{
  "spellcheck": {
    "enabled": true,
    "checker": "hunspell",
    "language": "en_GB",
    "color": "yellow"
  }
}
```

Running the same command again gives her hunspell with its `en_GB` dictionary and yellow underlines. She writes `language` as a plain dictionary name in hunspell's form. Had she given a path or a name containing spaces, Claude Code would have ignored the value and hunspell would have used its default dictionary.